Thinking tokens and answer tokens draw on the same limit in a Claude Opus 5.6 request, so a ceiling carried over from an older integration can truncate a long turn. For non-coding work at `max` or `xhigh` effort, 64,000 is the number to begin with, and agentic coding begins at 128,000. Responses at either size should be streamed. The Messages API parameter that holds this number is `max_tokens` (`MaxTokens` for C# and Go, `maxTokens` for Java and PHP).